The budget pause sequence on a Claude Managed Agents stream has a fixed order, emitted when a session's consumed list cost reaches its cap:

1. `session.thread_status_idle`, once for each thread as it pauses.
2. `session.usage`, giving the session's cumulative usage and tracked list cost.
3. `session.status_idle` with `stop_reason: budget_reached`.

Step 1 normally carries `budget_reached` too, but a thread whose final request both crosses the cap and finishes its turn reports `end_turn` there. Step 3 is the one to use for detection.